Each `vN/` directory in a `/claude-api hillclimb` run holds the record of one round of tuning a Claude app against an eval, including its results and transcripts. When the session or machine running the loop is ephemeral, the directory needs a second home. A CI runner and a remote session are typical cases. There, every round's `vN/` is also copied to storage that survives after the session or machine is gone.